**Questions and answers on helpers, audio and session details in the Zoom Video SDK for Linux**

The answers here reflect the video-sdk skill of the Zoom plugin for Claude. In the code, `video_sdk_obj` is the `IZoomVideoSDK` singleton, the SDK's root object.

*Where do feature helpers come from?*
The singleton supplies them. For media there are `getAudioHelper`, `getVideoHelper` and `getShareHelper`. The remaining getters are `getChatHelper`, `getRecordingHelper`, `getLiveStreamHelper`, `getLiveTranscriptionHelper`, `getPhoneHelper`, `getCRCHelper`, `getWhiteboardHelper`, `getSubSessionHelper` and `getCmdChannel`, the last of which returns `IZoomVideoSDKCmdChannel`.

*What does the audio helper control?*
`IZoomVideoSDKAudioHelper` handles the local user's own audio, meaning mic, speaker and mute.

```cpp
IZoomVideoSDKAudioHelper* audio = video_sdk_obj->getAudioHelper();
audio->startAudio();
audio->muteAudio(true);
audio->unmuteAudio();
audio->stopAudio();
```

*How is a microphone or speaker chosen?*
`getMicList()` and `getSpeakerList()` list the devices, and `selectMic(deviceID)` and `selectSpeaker(deviceID)` pick one.

*How does an app receive audio from other participants?*
Two things are required. The app calls `subscribe()` on the audio helper, and it implements the audio callbacks in `IZoomVideoSDKDelegate`. The counterpart to `subscribe()` is `unSubscribe()`.

*Where are the session's name and ID found?*
Those details belong to `IZoomVideoSDKSession`, which has four getters for them, covering name, ID, password and host.

```cpp
IZoomVideoSDKSession* session = video_sdk_obj->getSessionInfo();
const char* sessionName = session->getSessionName();
const char* sessionID = session->getSessionID();
const char* sessionPassword = session->getSessionPassword();
const char* sessionHost = session->getSessionHost();
```